Priya maintains a dozen helper definitions for her team's repository. Last week one of them had a stray colon in its YAML header, and she noticed only when Claude never delegated to it. She wants to catch such files before anyone opens a session.

In Claude Code, these helpers are custom subagents, and a file in an `agents` directory is skipped when its YAML frontmatter doesn't parse. Running `claude plugin validate` against the directory finds those files:

```bash
claude plugin validate .claude/agents
claude plugin validate ~/.claude/agents
```

Two limits matter. The command looks only at the directory passed to it, which is why Priya runs it once for each location. It also doesn't flag a file whose frontmatter parses but lacks a `name`. Claude Code treats such a file as documentation, so she checks for missing names herself.